In the spring of 2025, a data scientist at a federal agency worried that government users would be offered only a few older models. Anthropic's announcement of April 2, 2025 said otherwise. With Claude authorized for FedRAMP High and DoD Impact Level 2 (IL2) workloads on Google Cloud's Vertex AI, Anthropic said federal agencies could access the complete Claude model family. That included Claude 3.7 Sonnet, which Anthropic then called "our most intelligent model to date." FedRAMP is the federal program that standardizes security assessment for cloud services, and IL2 is a Department of Defense level. She could reach the models through the Vertex AI Model Garden, after setting up a Google Cloud environment with Assured Workloads configured for FedRAMP High or IL2.